**Q: There are requests waiting for higher spend limits in my organization, and I'd like to handle them from our own tooling. What does the Claude API offer?**

A: The Claude API's beta Organization endpoints call these spend limit increase requests and provide four calls:

```
GET  /v1/organizations/spend_limit_increase_requests
GET  /v1/organizations/spend_limit_increase_requests/{spend_limit_increase_request_id}
POST /v1/organizations/spend_limit_increase_requests/{spend_limit_increase_request_id}/approve
POST /v1/organizations/spend_limit_increase_requests/{spend_limit_increase_request_id}/deny
```

The first lists the requests with the most recent first, and the second retrieves a single request by its ID. The two `POST` calls record your decision: `/approve` approves a pending request and `/deny` denies a pending request. Your tool can list the requests and then post to one of those two paths for each pending one.